"Every ratio should be [Something] / [Revenue] or [Something] / [Something from this sheet]." That "Golden Rule" governs the operating ratios in a comparable company spreadsheet. Gross Margin and EBITDA Margin are always present, written in a row 7 example as `=E7/C7` in cell F7 and `=G7/C7` in cell H7. Added only when relevant are FCF Margin (free cash flow over revenue), Net Margin (net income over revenue) and Rule of 40 (growth % plus FCF margin %). The rule and formulas come from comps-analysis, a skill in the anthropics/financial-services repository.